**Q: Code review question. A colleague's Claude API request enables desktop control with a one-field tool entry. Did they forget the rest?**

They didn't. This is the whole `tools` array for a computer use agent:

```json
{
  "tools": [{ "type": "computer_toolset_20260801" }]
}
```

The `computer_toolset_20260801` entry takes no `name` and no display dimensions. Width and height aren't needed because coordinates are expressed in the pixel space of the screenshots your application returns, so the images themselves define the coordinate system. The thing worth checking in review is whether the agent should have every action available: individual actions can be turned off through the entry's `configs` field.